**Q: I've used Zoom's older scopes for years, but the newer four-part ones are unfamiliar. What does each segment mean?**

Those are Granular scopes, and the OAuth skill of the partner-built Zoom plugin (in Anthropic's knowledge-work-plugins repository) gives their format as:

```
{service}:{action}:{data_claim}:{access_level}
```

- `service` is the API category, such as meeting, user or recording.
- `action` is the operation, such as read, write or delete.
- `data_claim` is the specific data type, such as meeting, participant or invite_links.
- `access_level` is the scope of access, such as user, admin or account.

Take `meeting:write:invite_links:admin`: the service is meeting, the action is write, the data claim is invite_links and the access level is admin, so it creates invite links for the account.